**Using keys that already live in a secret store**

At a game studio, Ines keeps the build server's API key in AWS Secrets Manager and the crash reporter's key in an environment variable. She is connecting both services to Claude Tag, Claude in Slack, and doesn't want to paste a second copy of each key into a web form.

Her sessions run in a self-hosted environment, so the secrets file of the self-hosted Agent Proxy fits. The proxy is the component that adds credentials to Claude's outbound requests. Each entry in its secrets file names two things:

- **Where the proxy reads the secret**, such as a file or an environment variable. AWS Secrets Manager and Google Cloud Secret Manager also work.
- **The hosts the secret may be sent to.**

The proxy reads the secret itself. To put an entry to use, Ines refers to it by its id in a credential.